`server_name` is a field of each `mcp_tool_use` block, spelled `serverName` in Java and PHP and `ServerName` in C# and Go. It matters when Claude Opus 5.6 rejects an MCP connector server name in a conversation that is already running. Besides renaming the server in `mcp_servers` and `tools`, update `server_name` in every `mcp_tool_use` block that you send back. Doing so edits earlier turns, so you might need to drop the failing blocks.